# Troubleshooting: requests broke after adding a Claude Tag allow entry

An allow entry is a Bundle domain entry with the action `{"type": "allow"}`, managed through the Claude Tag API (beta, Claude Enterprise organizations only). Although it grants access, it can disturb traffic that worked before. Agent Proxy is the component that applies these entries.

**`POST` calls to the host are now refused.** Earlier, the environment's network access setting alone let them out. An allow entry added without `methods` covers just `GET`, `HEAD` and `OPTIONS`. The `POST` matches nothing, and in an Anthropic-hosted environment an unmatched request is refused when any level's allow entry limits its host to some methods or paths. An entry for `*`, or one limited by port alone, doesn't trigger that rule. The call succeeds again once another allow entry or a credential matches it, or once this entry lists `POST`:

```json
{
  "match": {
    "hosts": ["api.example.com"],
    "methods": ["GET", "HEAD", "OPTIONS", "POST"]
  },
  "action": {"type": "allow"}
}
```

**Requests arrive without their credential.** When an allow entry and a Bundle credential both match, the credential is usually attached, even one from a wider level. Certain channels are different. A channel with channel-only access can't use credentials from its workspace or wider, so its request can leave bare. Avoid allow entries for traffic that a credential already matches.

**A tool that uses client certificates or certificate pinning fails.** Agent Proxy decrypts requests bound for the entry's hosts, and both mechanisms break as a result.

**An `Authorization` header went missing.** On some Anthropic and GitHub hosts, `ghcr.io` among them, Agent Proxy strips an `Authorization` header that Claude set itself.